Every failure in a podcast-editing tool's logs reads simply "error". The developer parses the JSON of failed agent requests, records the top-level `type` field, and cannot work out why it never says anything more useful.

The handler is reading one level too high. Claude Managed Agents (beta) endpoints report failures in the standard Anthropic API error format: an HTTP status code together with a JSON body made of `type`, `error` and `request_id`.

```json
{
  "type": "error",
  "error": {
    "type": "not_found_error",
    "message": "Description of what went wrong"
  },
  "request_id": "req_011CRv1W3XQ8XpFikNYG7RnE"
}
```

The outer `type` is `"error"`. The specific kind of failure sits in the nested `error.type`, with values such as `invalid_request_error`, `not_found_error` or `rate_limit_error`, and `error.message` describes what went wrong. Logging the status code, `error.type` and `request_id` gives the tool entries that can be told apart.